**How to add a script to an Agent Skill and validate the skill**

An Agent Skill is a directory with a `SKILL.md` file: YAML frontmatter first, Markdown instructions after it. These steps add executable code to a skill stored in `./my-skill`.

1. **Choose a language.** Language support depends on the agent implementation that will run the code. Common options include Python, Bash and JavaScript.

2. **Save the script in `scripts/`.** This optional directory holds executable code that agents can run. The example here is `scripts/extract.py`.

3. **Make the script dependable.** Either keep it self-contained or document its dependencies clearly. Give it helpful error messages, and have it handle edge cases gracefully.

4. **Point to it from `SKILL.md`.** Use a relative path from the skill root, as with any reference to another file in the skill:

   ```markdown
   Run the extraction script:
   scripts/extract.py
   ```

   A Markdown link follows the same rule: `See [the reference guide](references/REFERENCE.md) for details.`

5. **Validate the skill.** The `skills-ref` reference library lives in the `agentskills/agentskills` GitHub repository, at https://github.com/agentskills/agentskills/tree/main/skills-ref. Run:

   ```bash
   skills-ref validate ./my-skill
   ```

   The command checks that the frontmatter of `SKILL.md` is valid and follows all naming conventions. One of those conventions is that the `name` field must match the parent directory name, so the skill in `./my-skill` declares `name: my-skill`. Others limit the name to 64 characters of lowercase letters, numbers and hyphens, with no hyphen at the start or end and no consecutive hyphens.